"Append, don't rewrite history" is the rule for old CRM notes that conflict with a deal's present state. It applies to notes or activities more than 90 days old, such as one carrying an outdated contract amount or one reading "customer is lost" while the deal's stage is still open. Claude is to leave the old note unedited and undeleted and write a new clarifying note. The rule is the notes-hygiene check of the `crm-autopilot` cleanup checklist in Anthropic's small-business plugin.